**Which upgrades of self-hosted Claude Managed Agents need network prep? I'm building a checklist for three installs: two on 0.16.0 with a model gateway in front of inference, and one 0.16.0 lab box with nothing in between.**

The two installs with a gateway need it, and the lab box doesn't. The proxy, firewall, and gateway preparation applies when two things are true: you're upgrading from release 0.16.0 or earlier, and traffic to or from your server passes through a proxy, firewall, or model gateway. Outbound model calls count as much as inbound requests.

On timing, the default rule is to do the work while the old release is still running and to edit settings only in the new release's files, unless a particular step says otherwise. Kubernetes dispatcher settings are one such exception, since they go into both releases' sandbox values files.